**Allowlist of model IDs for a streaming toggle**

*I'm adding a model picker and want to enable "stream" only where the Claude Messages API supports it. Exact IDs, please.*

These models support streaming on the Messages API, grouped by family:

- Fable: `claude-fable-5-2`, `claude-fable-5-1`, `claude-fable-5`
- Mythos: `claude-mythos-5-2`, `claude-mythos-5-1`, `claude-mythos-5`, `claude-mythos-preview`
- Opus: `claude-opus-5-6`, `claude-opus-5-5`, `claude-opus-5`, `claude-opus-4-8`, `claude-opus-4-7`, `claude-opus-4-6`, `claude-opus-4-5-20251101`
- Sonnet: `claude-sonnet-5-6`, `claude-sonnet-5-5`, `claude-sonnet-5`, `claude-sonnet-4-6`
- Haiku: `claude-haiku-5-5`, `claude-haiku-4-5-20251001`

That makes twenty IDs across five families. Copy the two dated ones carefully, since `claude-opus-4-5-20251101` and `claude-haiku-4-5-20251001` include a date suffix and the others don't. To stream from any of them, set `"stream": true` when creating the Message.